**RBAC Group names are not guaranteed to be unique**

An RBAC (role-based access control) Group read through Anthropic's Terraform provider has both a name and an ID. Nothing enforces that the name is unique, so a name alone is not guaranteed to point to one group. In Terraform, the group's name appears in the string attribute `name` and its ID in the string attribute `id`. Both are read-only and belong to the `anthropic_rbac_group` data source of the public beta provider `anthropics/anthropic`.